On Claude Sonnet 5.6, the prefix check applies whenever a Messages API request sends a `thinking` block back to the model. The "prefix" is everything that came before that block: the system prompt, the tools and every earlier message. The API confirms that none of these has changed. If any part differs, the default outcome is a rejected request, with a 400 error saying that the block is "bound to a different conversation".